A database engineer's scanning agent reports two suspected flaws. It can trigger one in the isolated test environment but not the other. She wonders whether to demand demonstrations, and whether to throw away the second report.

Anthropic addresses both points in "Using LLMs to secure source code" (May 27, 2026). If a sandbox is available to run the target, ask the discovery agent to build a proof of concept (PoC) of the finding, such as a script, a crashing input or a failing test. Building it helps the agent iterate and pin down the finding, and the artifact gives the verification agent, which independently checks exploitability, concrete evidence to evaluate.

The second report need not be discarded. Anthropic says findings the agent can't reproduce can still be reported, flagged as unproven, which keeps recall high: discovery should surface as many vulnerabilities as possible.